An auction house runs Claude's connection to its lot-catalog server on Kubernetes with default settings. While preparing a parallel deployment that issues certificates differently, the engineer is about to reuse those defaults without a second look.

One value needs attention. In a certificate option change on a Claude Enterprise MCP tunnel, the second Helm install's `gateway.replicaCount` must keep all installs at three tunnel clients or fewer, counting pods and hosts. Above that total, one can be refused. A default install has two clients, so beside one default install the second install gets `1`.

The lower count doesn't have to be permanent. After the first install has been removed, you can raise the second install's `gateway.replicaCount` to the value that the first install had and apply the change. That last step is optional.